The Grafana MCP Server, a plugin in the Claude marketplace on claude.com, names datasources among the parts of Grafana that it gives access to, along with dashboards and alerting. Its datasource tools include `create_datasource` and `check_datasources_health`. The first name uses the singular `datasource` and refers to creating one, and the second uses the plural `datasources` and refers to checking their health.